**I went to pick up an old Claude Code conversation on my Max plan and got a warning about my usage limit. What's that about, and do I lose the old context if I start fresh?**

That warning arrived in Claude Code 2.1.304 on October 19, 2026, for Pro and Max plans. It appears when resuming an inactive conversation would use a noticeable share of your 5-hour usage limit. You get two choices. One is to resume anyway and accept the usage. The other is to start a new conversation, and the earlier one is still within reach there: if you refer to the previous conversation, Claude can look it up.